**Resuming a tap-mode recording in Claude Code**

Resuming adds more speech to a Claude Code voice recording that stopped by itself in tap mode, the mode where taps start and stop dictation. Put the cursor at the end of the words left in the prompt and tap `Space` to record again. This works only if the words have not been edited. On the next tap to stop, Claude Code sends all of the text, provided at least three words were added.